**Where a Zoom plugin skill says when it should be used**

The statement of when to use a skill belongs in its `description`, a field limited to a brief 1-3 sentences. That field sits beside `name` in the YAML frontmatter, the header fenced by `---` lines at the top of the file. Below the header come the skill's title and a body that follows the PLAN.md template.

```markdown
---
name: skill-name
description: |
  Brief description (1-3 sentences).
  Include when to use this skill.
---

# Skill Title

[Content following the template in PLAN.md]
```

This layout is the SKILL.md structure given in the contribution guide of the partner-built Zoom plugin in anthropics/knowledge-work-plugins.